Rosa maintains internal tools for a furniture wholesaler, and her manager has asked for something that lives inside the company's Zoom chat. She has found several example projects and does not know which one to copy first.

The partner-built Zoom plugin, a Claude plugin for planning, building, and debugging Zoom integrations, includes a reference for this decision. It sits in Anthropic's knowledge-work-plugins GitHub repository at `partner-built/zoom-plugin/skills/team-chat/references/sample-comparison.md`, inside the Team Chat skill. The file is a quick matrix for choosing the right Team Chat or chatbot sample shape before building an integration.

Four shapes are compared: minimal webhook bot, full chatbot sample, LLM-enhanced bot and multi-language sample. Each row lists when the shape is best, its strengths and its watch-outs. Rosa can find the row whose "Best when" entry matches her goal, then read its watch-outs before writing code.